**How far back do Opus and Sonnet go for skills on Claude Managed Agents? Exact IDs please, I'm building an allowlist.**

For skills in Claude Managed Agents (beta), seven Opus models and four Sonnet models are supported.

Opus:
- `claude-opus-5-6`
- `claude-opus-5-5`
- `claude-opus-5`
- `claude-opus-4-8`
- `claude-opus-4-7`
- `claude-opus-4-6`
- `claude-opus-4-5-20251101`

Sonnet:
- `claude-sonnet-5-6`
- `claude-sonnet-5-5`
- `claude-sonnet-5`
- `claude-sonnet-4-6`

The two families stop at different points: the Opus list reaches back to `claude-opus-4-5-20251101`, the only ID here with a date suffix, while the Sonnet list ends at `claude-sonnet-4-6`. If your allowlist is meant to cover every supported model, remember that skills also work with certain Fable, Mythos, and Haiku models.